A retailer that Jonas has covered for years has just reported its quarter, and clients want his view quickly. The Earnings Analysis Skill in Claude for Financial Services creates fast-turnaround equity research earnings update reports on quarterly results. It focuses on beat/miss analysis, key metrics, updated estimates, and a revised thesis, and it generates an 8-12 page document of 3,000-5,000 words with summary tables and charts.

Suggested data sources are earnings call transcripts from Aiera, investor presentations from Daloopa or Aiera, and public company fundamentals from FactSet, CapIQ, or Daloopa. This Skill is meant for companies already under coverage. For a company that is new to Jonas's list, the initiating coverage research Skill is the matching one. Both are in research preview, available only to Claude for Financial Services users who sign up on the waitlist and are granted access.